Cloned from a template this morning, a second server for a furniture store's delivery-routing agent appears to do nothing, and the first server is already switched off. The team's Java monitor shows `workersPolling` stuck at 0.

That field belongs to the work queue stats of Claude Managed Agents (beta) and counts self-hosted workers that polled in the last 30 seconds. It is `workers_polling` in the API response, `workersPolling` in Java and PHP, and `WorkersPolling` in C# and Go.

For a worker that authenticates with an environment key, confirm that both of these variables are set on the worker host:

- `ANTHROPIC_ENVIRONMENT_KEY`
- `ANTHROPIC_ENVIRONMENT_ID`

Don't try to fix the connection by setting `ANTHROPIC_API_KEY` on that host, because doing so exposes an organization-scoped credential to the agent's tool calls.